**What `[VERIFY: ___]` means in a demand-letter draft**

An inline `[VERIFY: ___]` flag marks a fact that has not yet been verified, under a standard where "probably true" does not count and every fact must be checked. Just before that check, the user confirms the intake's tone posture (relationship-preserving, measured or scorched-earth), since it shapes framing, verbs and consequence language. The two checks are items 6 and 7 of the pre-draft gate, run before drafting by the `demand-draft` skill in the litigation-legal plugin of Anthropic's claude-for-legal repository.